`/ip-legal:clearance` and `/ip-legal:fto-triage` are two skills in the IP Counsel Plugin of Anthropic's claude-for-legal repository. The first screens a proposed trademark; the second does freedom-to-operate (FTO) triage, asking whether someone else's patent blocks a product. Both are first-pass triage. What they return is a research package for an attorney, not a clearance opinion, and the plugin's README says the skill states this on every run. A clearance call looks like this:

```
/ip-legal:clearance "APEXLEAF"
```